**Q: I'm fairly new to AI coding tools and heard Anthropic has a talk somewhere about using Claude inside VS Code. What is it, and do I have to catch it at a set time?**

You're likely thinking of "Building the future of AI coding with MCP in VS Code and Claude," a webinar on claude.com. It is listed as on demand, so there is no scheduled session to attend. The listing calls it a "technical deep dive" and says it shows how VS Code's full MCP implementation unlocks powerful AI coding workflows with Claude. The featured speakers are Theo Chu, Product Manager, MCP at Anthropic, along with Harald Kirschner and Burke Holland, both of Microsoft.